The month-end-prep skill in Anthropic's small-business plugin teaches a rule for reconciling payment processor settlements: compare net to net. The ledger records the net bank deposit, but the processor's report shows the gross sale. Matching those two directly makes every row show a discrepancy exactly the size of the fee. The figure to match is the processor's net payout, which is gross minus fees.